**An empty process list does not clear a Claude Code version for removal**

An administrator may look for running Claude Code processes on one host, find none, and conclude that an old version is unused. On network storage shared by several machines, such as an NFS home, that conclusion can be wrong, because processes on other machines are invisible from that host. The rule for cleanup on shared storage is stricter: remove an old version only once no machine at all can still be running it.